**Q: My notebook holds hours of computed state, and I'm nervous. Could Claude Code run something in my Jupyter kernel without me noticing?**

The tool that runs code in the kernel, `mcp__ide__executeCode`, can't run anything silently. It belongs to the `ide` MCP server that connects the Claude Code CLI to VS Code, and every call follows the same two steps:

1. The code appears as a new cell at the end of the active notebook.
2. A VS Code Quick Pick menu asks you to select **Execute** or **Cancel**.

If you select **Cancel** or press `Esc`, nothing runs. The menu appears on each call, so approving one cell doesn't approve the next.